**Q: My prompts to Claude would work better with a long rulebook and a few sample answers, but resending all of that on every call feels wasteful. Is there a feature for this?**

Yes, it's called prompt caching, and it's part of the Claude API. Prompt caching lets you store context from your prompt and reuse it on later calls. The practical effect is that material you might otherwise trim, such as detailed instructions and example responses, becomes much easier to justify including. That extra context improves every response Claude generates, so your rulebook and sample answers are a good fit for it. You mark the content to cache with `"cache_control": {"type": "ephemeral"}`. The first call creates the cache entry, and later calls reuse it.